**Q: I learned a while ago that limiting Grep output also shrinks the totals, so I never trust `numMatches` when `head_limit` is set. Is that still needed with the TypeScript Agent SDK?**

Only on old versions. Before Claude Code v2.1.208, a `head_limit` or `offset` that truncated the entries listed by the `Grep` tool also truncated those totals. From v2.1.208 onward, `numFiles` and `numMatches` in `count` mode are totals over the full result set, even when the list of entries is cut short.

That guarantee is stated for `count` mode, the mode that reports per-file counts. The SDK version tracks its bundled Claude Code version, so an SDK release with patch number 208 or later has the newer behavior.